# How to let Claude Duet pay for a purchase

Claude Duet is a research preview of Claude that you message like a person. It is offered through a waitlist on Pro, Max, and Ultra plans in the US, India, Indonesia, Brazil, and Japan.

**1. Choose the right partner service.** Claude Duet works with three. Link, Stripe's digital wallet, and Shop Pay, Shopify's wallet, pay for purchases you approve. The third, Stripe, serves a different job: checking your Stripe account for unpaid invoices and drafting reminder emails for your approval. That job uses the Stripe connector, which is separate from Link.

**2. Connect the wallet inside Claude Duet.** Link and Shop Pay are not connected through the connectors directory, and for now Claude Duet is the only place where they are available.

**3. Describe the purchase and review the request.** Claude Duet is designed to show what it is about to do and to ask before every purchase. The same design covers sending a message, signing a document, and deleting anything. If you can't respond right away, it completes the rest of the task and returns with the approval request later.

**4. Approve.** Each purchase is made with a one-time card that works for that purchase alone.

**5. Take any problem to the right party.**

- The store handles order status, delivery, returns, and product refunds.
- For a Link charge or Link account problem, select "Get help" in the Link app or visit Link support.
- Shop support handles a Shop Pay charge or Shop Pay account problem.
- Claude support is the contact when Claude Duet picked a different product, store, or option than you intended.